A physician who designs studies but rarely programs has been asked to look over the code behind a trial forecast. He worries about long blocks with names that mean nothing to a clinician. The Clinical Trial Forecast skill in the anthropics/life-sciences repository sets a style rule on this point. Its simulation brief, the prompt for the agent that writes the program, asks that every function in `simulate.py` be short and named for what it does in the trial. The brief gives these examples and leaves the list open:

```
sample_epistemic
simulate_trial
analyze_trial
program_success
```

In code that follows the rule, he can scan the function names first and find, for instance, where the trial is simulated and where it is analyzed.